**`scripts/review.py` in scan-plugins**

`scripts/review.py` is the script that the scan-plugins GitHub Action (anthropics/claude-plugins-community) uses for its AI review. It sends the policy prompt and all of a plugin's files to Claude with no tools. Because the model sees only the request, it has no way to read the runner, run anything or use the network. A single request is used when the plugin has at most 1.5 MB of text. Zip archives of at most 4 KB are shown as hex, while images, fonts and documents are listed without their content.